**How to check an AI-assisted vulnerability report before sending it**

These steps follow the advice in Anthropic's article "Preparing your security program for AI-accelerated offense." They apply when you have scanned someone else's code, such as a dependency, an open-source project or a vendor product, and want to report a finding to its maintainer.

**Step 1: Explain the bug from memory.** Close the editor and describe what goes wrong. Anthropic offers this as a self-check: if you have to look back at the model's output to describe the failure, you do not yet understand the bug well enough to report it.

**Step 2: Attach a working reproduction.** This can be a proof-of-concept that the maintainer can run, or a test case that fails. Anthropic says either one is more credible than any amount of explanation.

**Step 3: Write a patch.** Aim for a fix that you would accept if you maintained the project. A patch shows that you know the codebase well enough to solve the problem in a way that fits the project's conventions.

**Step 4: Disclose the model's role in the first line.** If an AI model found the bug or drafted the text, say so at the very top. Anthropic's reasoning is that maintainers will find out anyway, and that hiding the involvement costs more credibility than admitting it.

**Step 5: Confirm that a person stands behind it.** Anthropic's overall condition is that a report is sent only once a human has verified it and is willing to attach their name.